Rafael, an operations developer, liked the dashboard page Claude Code published for him last week. Now he wants to go further and build an equipment-booking tool for his department, with server-side logic behind it, and he plans to ship it the same way.

That is the wrong fit. The dashboard was a Claude Code artifact, a live, interactive web page published from a session to a private URL on claude.ai. Artifacts suit output that is easier to look at and interact with than to read as terminal text, such as dashboards, annotated diffs, option comparisons and timelines, and there are constraints on what an artifact's page can load. An internal tool that needs a backend should be deployed on your own infrastructure instead of being published as an artifact. Rafael should host the booking tool on his company's systems.